**Making everyone sign in to Claude Desktop through single sign-on**

An organization that wants every one of its users to authenticate the same way in the Claude Desktop app can do so on a Team or Enterprise plan by requiring SSO (single sign-on). An administrator setting up OIDC finds the steps in the Claude Enterprise Administrator Guide, while one configuring SAML uses the support article titled "Setting up SSO".